**Q: Does the batch discount on Claude Mythos 5 only knock down input tokens? Output is where our money goes.**

It covers both. Claude Mythos 5 requests sent through the Batch API get 50% off input and 50% off output. Starting from the base prices of $10 per million input tokens and $50 per million output tokens, that works out to $5 and $25.

Take an output-heavy workload of 1 million input tokens and 4 million output tokens. At base prices it costs $10 + $200 = $210. Through the Batch API the same tokens cost $5 + $100 = $105, and $100 of the $105 saved comes from output. Claude Mythos 5 is open only to organizations verified through Anthropic's verification programs.